Following an upgrade, Daniel's Zoom note-taking bot on Linux has two complaints: an error constant in his handling code is no longer recognized, and a value he used to leave out when joining now appears to be demanded.

Both match categories of common breaking change in the Meeting SDK Linux guide of the partner-built Zoom plugin (anthropics/knowledge-work-plugins).

The first is an enum value rename. The guide's example is `SDKERR_NORECORDINGINPROCESS` becoming `SDKERR_NO_RECORDING_IN_PROCESS`, and the fix is to map old names to new ones.

The second is a new required field. Here the example is `app_privilege_token` becoming mandatory, and the fix is to add it to the bot's config. These are the guide's illustrations of each kind of change, so Daniel applies the same remedies to whichever names his version altered.